**The three kinds of Claude API latency levers**

Claude API latency levers, the changes that can make an application respond faster, come in three kinds, sorted by what each one risks. The first kind is request and display settings, the second is loop and output changes, and the third is tradeoffs. That list also gives the default testing order. When neither the request for the work nor the workload's latency profile sets a different order, test request and display settings first, then loop and output changes, and leave tradeoffs for last.